A chef scouting a storefront for a wine bar in Manhattan wants to understand the area before signing a lease. She is curious about the boundaries the address falls within, the business licenses on record, and anything to do with alcohol and proximity.

Among the tools of Akil — New York City, the Claude plugin for the city's public records, six concern boundaries and businesses:

```
akil_boundary_facts
akil_boundary_shape
akil_boundary_activity_summary
akil_business_licenses
akil_business_location_context
akil_alcohol_proximity_summary
```

The three `akil_boundary_` tools cover facts, shape and an activity summary. The two `akil_business_` tools cover licenses and location context, and `akil_alcohol_proximity_summary` is the one named for her alcohol question. She should treat the results as research only: Akil does not make official agency determinations, and its listing advises checking coverage and result limits before drawing conclusions.